**I mounted a SPIFFE-issued OIDC token for the MCP tunnel's setup component. How does the Helm chart learn where the file is?**

Set `api.wif.tokenFile` to the mount path. Anthropic's chart then sets the environment variable `ANTHROPIC_IDENTITY_TOKEN_FILE` to that path, and the setup component, which authenticates through Workload Identity Federation, reads its token from there.

The mount itself is declared with `setup.extraVolumes` and `setup.extraVolumeMounts`. By default, the chart projects a Kubernetes ServiceAccount token for the setup component instead. The same steps work for a token from Vault, a cloud-SDK sidecar or another identity provider. MCP tunnels on Claude Platform are in research preview.